**Q: Why does the clinical-trial-protocol skill keep printing lines about what it's searching? Is that intended?**

It is intended. Anthropic's clinical-trial-protocol skill (healthcare plugin, anthropics/healthcare repository) tells Claude to always report status during the research step, so that the user sees database queries and document reviews in real time. The skill defines formats for these messages, including these two for a database query and for results found:

```
🔍 Searching [DATABASE] for [terms]...
✓ Found [N] results: [summary]
```

The same notes tell Claude to be thorough in this step, on the grounds that "protocol quality depends on good research".